**Q: A contractor needs a Console Admin API key for a cost dashboard. Is there any access bundled in that I might not expect?**

Check whether the Safety Cases API is available to your Claude Console organization. A Console Admin API key created while it's available can also read that organization's Safety Cases and respond to them. There's no way to leave this access out when you create the key, and Console Admin API keys have no scopes you could use to narrow it to cost reporting.

The control you do have is over people: limit who can create a key and who holds one. Decide whether the contractor should be in that group, bearing in mind that the key reaches the whole organization.